**Timeline: a Slack workspace's record in Claude Tag**

The stages below follow three read-only attributes, `id`, `created_at` and `updated_at`, as reported by the `anthropic_beta_claude_tag_slack_workspaces` data source of the Anthropic Terraform provider, which is in public beta.

**Before setup.** A lookup that passes Slack's identifier for the workspace in `slack_workspace_id` returns nothing, since the workspace is not set up.

**Setup.** The workspace has an `id` that starts with `slws_`. Its `created_at` records the time of setup, whichever route was used. The same lookup now returns this workspace alone.

**A setting changes.** `updated_at`, the time at which Claude Tag's record of the workspace last changed, moves on every change to a setting. Neither `id` nor `created_at` is affected.

**Something outside the response changes.** `updated_at` can also move when the thing that changed appears in no response. For that reason a later timestamp is a signal to read the workspace again, and it does not prove that any setting is different.

**A Bundle is attached or detached.** That action does not by itself move `updated_at`.

**Removal and a second setup.** The workspace is given a new `id`, and the earlier one goes on returning 404. The guarantee on `created_at` is tied to the identifier: it does not change for as long as `id` does not.

**Recovery.** To learn the new `slws_` identifier, look the workspace up by its Slack identifier. That means passing the value found at `slack.workspace_id` in the workspace object, such as `T0123ABCD`, as `slack_workspace_id`. The argument does not take the object's `id`.